**Domain entry: the two required parts in Claude Tag**

A domain entry is an object that belongs to a Claude Tag Bundle and says what happens to certain requests. It needs two fields. `match` is an object that selects the requests, and `action` is an object whose `type` is `allow` or `block`. The API reference and error messages use the name Bundle Domain for the same thing. The Claude Tag API is in beta and is limited to Claude Enterprise organizations.

```json
{"match": {"hosts": ["docs.example.com"]}, "action": {"type": "allow"}}
```